After moving a travel-booking agent to a newer Claude model, a developer sees more tool rounds per conversation and longer replies, yet bookings are no more accurate. The prompt still says "verify twice" and "be maximally thorough," lays out a mandatory step-by-step procedure, and asks for a hand-rolled reasoning scratchpad.

These four patterns are the usual stale prompt text: over-specific instructions added to compensate for an older model. A newer model follows them to the letter, and the extra tool rounds and writing are billed with no accuracy gain. Anthropic's support-desk evaluation showed this when prompts written for Claude Opus 4.8 ran on Claude Opus 5 and cost more per ticket for no change in accuracy.

The fix is to audit the prompt against the current model. Running `/claude-api prompt-audit` in Claude Code reports text written for a different model.